**Suppose I've signed the claude-code-playground contributor agreement and later learn that something I represented in it is inaccurate, even slightly. Do I have to tell anyone?**

Yes, you tell Anthropic, PBC, which the agreement calls the Company. Section 8, "Notification," of the Individual Contributor License Agreement v2.2 for the claude-code-playground repository reads: "You agree to notify the Company of any facts or circumstances of which you become aware that would make these representations inaccurate in any respect."

The representations are the statements a contributor makes in the agreement, such as being legally entitled to grant the license (section 4) and each Contribution being the contributor's original creation (section 5). The duty is tied to what you become aware of, and the phrase "in any respect" means a small inaccuracy is covered as well as a large one.